**Q: I noticed something called "siege" in the math-proof plugin. What does it actually do?**

Siege is a Claude Code skill in the math-proof plugin, which lives in Anthropic's claude-plugins-official GitHub repository. It takes a single hard mathematics problem and works on it in rounds. In each round a judge writes a few self-contained questions, independent workers answer them, and the judge maintains a ledger recording which claims are proved, which are refuted and which remain open. The rounds continue until the judge concludes or the rounds run out, and a `proof.md` file then states plainly what is and is not proved. Plan for a long job: the skill's own description says that a run takes hours and dozens of worker runs.